The ap-processor skill, part of Anthropic's small-business plugin, tells Claude to flag any recurring vendor bill whose amount moved more than 10% from the prior period. Recurring bills include items such as rent, insurance and the phone bill. The skill's coding rules explain that such a change is often the only visible sign of a rate increase the owner never agreed to.